**Q: What does "Reframe the Question" mean in the Bio-Research plugin's risk assessment skill? Example?**

It means adjusting a project's scope so that it depends on fewer critical assumptions while maintaining its impact. Anthropic's Bio-Research plugin lists it as Strategy 3 of five for mitigating high-risk assumptions, those scored 4 or 5 on the skill's 1-5 risk scale.

The skill's example concerns enteroendocrine cells. The original project sets out to identify new enteroendocrine cell types, which is high risk because such cell types may not exist. The reframed project instead aims to better characterize cell types that are already known but incompletely understood, which carries lower risk. The subject area stays the same, but the work no longer hinges on undiscovered cell types being real.